Marcus is building an internal catalog page for a publishing house and wants a readable label for each skill. Two things worry him: a skill created without a label might show up blank, and he isn't sure whether the label can serve as the catalog's key.

The read-only `display_name` attribute of the `anthropic_beta_skill` data source, part of the Anthropic Terraform provider (public beta), is a human-readable, single-line label for the Skill, with a maximum of 255 characters. It is always set, because when it is omitted at creation it is derived from the `name` in the SKILL.md frontmatter. It is not unique, however, so two Skills can carry the same label. Marcus shows `display_name` to readers and keys the catalog on `id`, the skill's unique identifier.

```hcl
data "anthropic_beta_skill" "style" {
  skill_id = var.skill_id
}

output "label" {
  value = data.anthropic_beta_skill.style.display_name
}
```